Kofi has been asked to set ground rules for his team's help content. Two things worry him: technical mistakes going live, and bug notices that nobody revisits.

The `/kb-article` skill in the customer-support plugin, part of Anthropic's knowledge-work-plugins repository, provides a review and maintenance schedule on the grounds that knowledge bases decay without maintenance. Two entries match his worries. New article review happens before publishing and consists of peer review, plus an SME (subject matter expert) for technical content. Known issue updates happen weekly, with the status updated on all open known issues. In practice, Kofi has a colleague read each new article before it goes live, adds an expert when the content is technical, and sets a weekly pass over every known issue still open.